A digital services lead at a federal agency is briefing his team on an AI platform built for government. An engineer asks whether it will be a thinner, slower-moving version of what private companies get.

Anthropic's description of Claude for Government addresses that question. The platform delivers Claude's coding and agentic work capabilities through a FedRAMP High authorized environment. According to Anthropic, agencies get capabilities comparable to those of its commercial customers, without compromising compliance requirements. Anthropic also says that new capabilities generally arrive on the commercial release cadence. The lead can pass on those claims in Anthropic's own terms: the capabilities are "comparable," and new ones "generally" follow the commercial schedule.